**Briefing: What an Advisor Receives from client-review**

*Subject.* The client-review skill sits in the meeting-prep-agent plugin of anthropics/financial-services, Anthropic's GitHub repository of financial-services agents and skills. Its purpose is to prepare wealth-management client review meetings by condensing account data into a meeting-ready form: performance summary, allocation analysis, talking points and action items.

*Deliverables.* The advisor should expect a client review summary of one page, in Word or PDF. With it come a performance table that includes benchmarks, an allocation pie chart comparing current with target, recommended action items and an agenda for the meeting.

*Suggestions.* Based on the review, the skill has Claude propose items from six areas. Two carry conditions: rebalancing trades are suggested if drift from the target allocation exceeds thresholds, and Roth conversion opportunities are raised if applicable. The other four are tax-loss harvesting opportunities, cash deployment or withdrawal planning, beneficiary updates or estate planning needs, and an insurance review spanning life, disability and LTC (long-term care) cover.

*Closing and record keeping.* The skill's notes say that every client meeting should finish with clear action items and next steps with dates attached. Meeting notes are to be documented, as is any change to the client's Investment Policy Statement (IPS), which states target allocation, risk tolerance and constraints.

*Compliance.* The skill instructs that all materials be compliant with firm policies and regulatory requirements. The repository's README adds that nothing in it constitutes investment, legal, tax or accounting advice, that the agents draft work product for review by a qualified professional, and that the user is responsible for verifying outputs.